**Admin role selected, yet workspace options look limited (Claude Platform on AWS)**

Holding the Admin role in the Claude Console opens up creating, renaming, and archiving workspaces on Claude Platform on AWS, but the role isn't the only factor. What an Admin or a Developer can see and change also follows from the principal's IAM policies. The screen in question, which lists workspaces for each region, sends everything except spend limits through the AWS gateway. It is the **Workspaces** page.